**Our chat UI shows a friendly "let me look that up" line from the model ahead of each tool call. It disappeared when we began requiring the call on Claude Opus 5. Is quality going to suffer too?**

The missing line is expected. With forced tool use, where `tool_choice` has type `tool` or `any`, a response from Claude Opus 5 or another model that accepts forcing begins with the `tool_use` block. No explanation comes before it, and asking for one in the prompt doesn't change that.

As for quality, Anthropic's testing suggests that dropping the explanation doesn't reduce performance. If the UI needs that lead-in text from the model, set `tool_choice` to `auto`, which lets Claude explain before calling a tool but doesn't guarantee a call.